**Size limits on user profile metadata in the Claude API?**

Three limits apply to the `metadata` body parameter of the Update User Profile endpoint, `POST /v1/user_profiles/{user_profile_id}`. The map has a maximum of 16 keys, each key can be up to 64 characters long, and each value can be up to 512 characters long. Values are strings, since the parameter's type is `map[string]`.

Updates merge into the stored metadata: keys you send overwrite existing values, and keys you leave out stay. To drop a key you no longer need, send it with an empty string as its value.